A company selling warehouse shift-handover software lets each customer pick where Claude runs: Microsoft, AWS or Google. One engineer must write the function that enables experimental features and would prefer not to write it four times.

Four platforms take beta names, which identify experimental features, in the `anthropic-beta` header just as the Claude API does:

- Claude in Microsoft Foundry
- Claude Platform on AWS
- Claude Models on Google Cloud (Anthropic managed)
- Claude Models on Google Cloud (Google managed)

For several betas, the function should emit one header with commas between the names:

```http
anthropic-beta: feature1,feature2,feature3
```

The single header matters because the Google managed offering reads only one `anthropic-beta` header and ignores the rest. Names are identical across platforms, though not every platform accepts every beta. Amazon Bedrock's InvokeModel API is outside this list and reads names from the request body.